**"Classifier results" and "Advisory classifiers"**

**Classifier results** is a heading in Claude's pull request comment, and **Advisory classifiers (not counted toward this verdict)** is a heading in the Claude Approvals check's summary. A classifier's line appears in one of these two places. To see a line for a custom classifier you just added, merge its definition and the rule that names it, then wait five minutes. After that, open a non-draft pull request that changes a file matching the rule's `paths` patterns. Claude Approvals is in public beta for Team and Enterprise plans.